A sales-research assistant browses mostly to read company pages. Its developer would like the reading actions loaded up front and the clicking and dragging actions held back until Claude searches for them.

The browser use tool (`browser_toolset_20260801`) on the Claude API doesn't allow that split. Each member tool's value in `configs` has a `defer_loading` field, `false` by default, that sets whether the toolset's definition is deferred for tool search. It must resolve to the same value on every enabled member, so the toolset is deferred as a whole or not at all.

With the four optional members (`file_upload`, `javascript_exec`, `read_console`, `read_network`) left disabled, deferring means setting the field on the other 27. One of those 27 entries looks like this:

```json
"read_page": { "defer_loading": true }
```

If the assistant never needs dragging, setting `"enabled": false` on `left_click_drag` removes that member instead.